**Q: Last time I tried, Claude Desktop wouldn't start a Code session in WSL when I'd signed in with AWS. Is that combination simply unsupported on Claude Platform on AWS?**

It's supported, depending on your version. From Claude Desktop 20.10192.0, Code sessions in Windows Subsystem for Linux (WSL) work with AWS sign-in, the method where each person signs in as themselves using your organization's IAM Identity Center details. Versions before that can refuse to start such sessions, so check which one you have and update if needed.

One condition remains on 20.10192.0 or later: your WSL distribution has to mount the Windows drive. It does this by default, so confirm that nobody has changed that behavior.